**`MAX_TOOL_TURNS` cap in the Ruby MCP client**

`MAX_TOOL_TURNS` is set to 10 in the Ruby client of the Model Context Protocol (MCP) "Build an MCP client" tutorial (docs version 2026-07-28). Once `process_query` has used all 10 tool-use turns, it keeps the text of Claude's last response. If that response still holds an `Anthropic::Models::ToolUseBlock`, those tools are not run, and a notice is appended.

```ruby
response.content.each do |block|
  final_text << block.text if block.is_a?(Anthropic::Models::TextBlock)
end
if response.content.any?(Anthropic::Models::ToolUseBlock)
  final_text << "[Stopped after #{MAX_TOOL_TURNS} tool-use turns]"
end
final_text.join("\n")
```